**Design note: keeping tools with side effects from running on a failed turn**

This note covers agents built on the Claude SDK tool runner (beta) whose tools change something outside the conversation, such as a tool that creates an order. Occasionally a response doesn't match its schema. On models later than Claude 5.5, the stop reason `schema_enforcement_failed` can mark such a turn, and the runner ordinarily doesn't execute that turn's tool calls. Four exceptions exist, and each yields a design rule.

**Keep the SDK current.** Releases from before August 26, 2026, can run a failed turn's calls, even a call that never finished. Depend on the latest version of your SDK.

**Guard the helper method.** `generate_tool_call_response()` in Python and `generateToolResponse()` in TypeScript run those calls when invoked. Invoke them only for the stop reason `tool_use`. The same check belongs in front of any code of yours that executes a tool call directly.

**Keep the failed turn out of the history.** In TypeScript and PHP, placing that turn as the last message through `pushMessages()` or `setMessagesParams()` makes the runner execute its calls. Omit the turn.

**Leave eager execution off.** Python's `run_tools_eagerly` option, named `runToolsEagerly` in TypeScript, allows a complete call to run before the turn stops. The call may therefore have taken effect by the time the turn ends in a schema failure. Tools with side effects should run with this option off.

For recovery, inspect the final message for `schema_enforcement_failed`, then start a new runner with messages that exclude the failed turn.